**My bash batch script on a Google Cloud VM exchanges a token once at startup and then loops over Claude API calls for hours. I assumed federation renews itself. Doesn't it?**

Automatic renewal comes from the Anthropic SDKs, not from the exchange itself. In Workload Identity Federation, Google identity tokens expire after roughly 1 hour, and the Claude API access token is valid for the `expires_in` seconds that the exchange returns.

When you give an SDK a token provider, a function that returns a fresh identity token, the SDK calls it again and repeats the exchange automatically before expiry. A shell script has no such loop. If yours runs longer than `expires_in`, refresh on a timer and repeat the exchange at `POST /v1/oauth/token`.